**`recordings_list` (Zoom MCP tool)**

`recordings_list` is a tool on the Zoom MCP server that the partner-built Zoom plugin bundles for Claude. According to the plugin's `zoom-mcp` skill, `userId` is required, while `from`, `to`, `meeting_id`, `trash`, `trash_type`, `page_size` and `next_page_token` are also accepted. The tool needs the OAuth scope `cloud_recording:read:list_user_recordings`.

```text
recordings_list
  userId: "me"
  from: "2026-03-01"
  to: "2026-03-06"
  page_size: 10
```